A first-draft deck usually needs refining, and a freshly populated model may contain an outlier worth investigating. The common pattern splits that work across two tools on one file: Claude Cowork creates the draft or pulls in the data, and then the user opens the result in PowerPoint or Excel and continues with Claude in Microsoft 365, the in-app add-in. Most real work involves both.